The Autodesk Fusion plugin, listed in the Claude marketplace, lets users create, modify, and inspect CAD (computer-aided design) geometry in Fusion. It works through a component called the Fusion MCP server, which connects Claude to a live Autodesk Fusion session. Over that connection, Claude sends tool requests and performs real-time modeling and command-based operations directly in Fusion.